Zoom is asked for a fresh access token only on a cache miss in the Server-to-Server OAuth pattern shown by the Zoom plugin for Claude. The check is `redis.get('access_token')`, which gives back null if that key does not exist. On null, the code fetches a token with `getToken()` and caches it with `setToken(redis, { access_token, expires_in })`. This cache-first logic lives in the `tokenCheck` middleware, in `middlewares/tokenCheck.js` of "S2S OAuth with Redis Caching (Production Pattern)".